The `k12-lesson-differentiation` skill in anthropics/k12-teacher-skills tells Claude to make a Claude Doc for each document that became one, teacher plan first. Each Doc is titled with the lesson and the document's name. It holds everything from that document in `differentiation.json`, the lesson's content file, in the same order, and a `number_line` goes in as a picture. Claude reads the first Doc back before writing the rest. If a Doc can't be created, Claude makes that document Design pages instead and does not mention Docs to the teacher.